For a home-brewing companion app, a Python developer has a working alcohol-content calculator and wants Claude to use it instead of estimating. Pasting an explanation into each user message feels clumsy.

The calculator should be defined as a tool. Defining a tool on Claude Platform covers three things: specifying its schema, writing an effective description, and controlling when Claude calls it. Here that means declaring two numeric gravity readings, explaining what the function computes, and deciding when it gets called.

With the Python SDK's tool runner (beta on every model), tools are defined with the `@beta_tool` decorator, type hints and docstrings:

```python
@beta_tool
def estimate_abv(original_gravity: float, final_gravity: float) -> str:
    """Estimate a beer's alcohol by volume from two gravity readings."""
    return str((original_gravity - final_gravity) * 131.25)
```

The number is encoded as a string before being returned. Async clients use `@beta_async_tool` with `async def`.